At a consumer electronics startup, the marketing team wants to adopt an AI vendor's tool and also launch a product under a new brand name, and the company has no written rules on AI use. Two of Anthropic's 12 practice-area plugins for Claude apply. AI Governance Legal triages AI use cases against the organization's governance tiers, runs impact assessments, reviews vendor AI terms, and can draft a starting AI policy. IP Legal covers the brand name, because it conducts trademark clearance and freedom-to-operate triage. The same plugin drafts and responds to cease-and-desist letters, handles DMCA takedowns and open-source compliance, and screens invention disclosures. Each plugin is built around one legal role and opens with a short setup interview about the team's practice.